**Create Tunnel and the CA certificate requirement**

Create Tunnel (`POST /v1/tunnels`) in the Claude API provisions an MCP (Model Context Protocol) tunnel that is not yet ready to carry traffic. The new tunnel rejects MCP traffic until at least one CA (certificate authority) certificate is added to it. One certificate is the minimum. The endpoint is in the Tunnels API, which is a research preview, requires the `anthropic-beta: mcp-tunnels-2026-06-22` header, and may change without a deprecation period.